**I usually figure out my rubric as I go through the first stack of exams. I assume Pensive's AI grader needs a finished rubric up front?**

It doesn't. Pensive built its calibration process for that situation. Co-founder Yoonseok Yang notes, "Often instructors start grading without a clear rubric." Calibration here means bringing the AI's grading in line with the instructor's preferences. Pensive's system, which is powered by Claude, processes all of the submissions, clusters them by common mistakes, and shows representative samples with preliminary AI grades attached. The instructor then modifies the rubric and gives feedback. According to Anthropic's case study on Pensive, this effectively teaches the AI to grade the way the instructor would.